Per-request control and workspace controls are the two mechanisms that took over from Claude Platform's legacy US-only opt-out. The opt-out was a single organization-level setting that restricted all requests to US-based infrastructure. Per-request control is the `inference_geo` parameter, which specifies `"us"` or `"global"` on each API call to Claude 4.6 and later models. Workspace controls are the `default_inference_geo` and `allowed_inference_geos` settings in the Claude Console, which enforce a geo policy across all keys in a workspace.